**I keep forgetting to bump version numbers on our internal Claude Code plugin. Can people just get whatever I commit?**

Yes. Drop the `version` field and users of your Claude Code marketplace plugin will track your commits rather than a version string. It has to be absent in both places where Claude Code looks for it: the plugin's `plugin.json` and the plugin's entry in `marketplace.json`. This approach covers installs other than an in-place load (from a marketplace added from a local path) or one from a `command` source. Users still pick up changes through background auto-update, if someone turned it on for your marketplace, or by updating themselves, for example with `claude plugin update <plugin>@<name>` in the shell.